The owner of a five-person design studio is deploying one agent for invoices and another for calendars, and wants the simplest defensible way to keep their rights from sprawling. Anthropic's guide "Zero Trust for AI agents" covers this under privilege scoping, which determines when permissions apply and how long they last. At Foundation, the guide's minimum tier for smaller deployments or initial implementations, the capability is static least-privilege roles per agent function. The owner defines role boundaries during deployment, reviews and certifies permissions periodically, and removes unused permissions during those reviews. Each agent receives only the static permissions its tasks require, an approach the guide says aligns closely with role-based access control (RBAC). The guide also warns that static permissions remain active indefinitely, creating persistent exposure.